**Q: Someone told me the test of a good Claude Code prompt is whether a coworker could act on it. Is that really Anthropic's advice?**

It is. Anthropic's guide on scaling agentic coding advises treating Claude like an engineer: ask yourself whether a teammate would understand exactly what you're asking for, based on the prompt alone. If not, anticipate the questions they would have next and the points they would want clarified before starting work, then give those details to Claude proactively. The guide adds that, as with any AI agent, providing the right structure, contents and order in a prompt is critical for optimal results.